Devon maintains a language-school app on his own. He is about to update the JavaScript package that powers its in-app meetings, and he assumes his calls will keep working as long as the underlying phone libraries look unchanged.

The partner-built Zoom plugin in the anthropics/knowledge-work-plugins repository warns against that assumption. Its React Native Meeting SDK architecture notes say: "Wrapper updates can change JS signatures while native SDK versions evolve independently."

The wrapper in question is `@zoom/meetingsdk-react-native`, the JavaScript API layer of the Zoom Meeting SDK for React Native. It wraps the native SDKs, MobileRTC on iOS and ZoomSDK on Android, and those native versions move on their own track. A signature, meaning the shape of a JavaScript call, can therefore differ after a wrapper update. Devon treats the wrapper version and the native versions as separate things and rechecks his JavaScript calls after updating the package.